The progress spinner in a real-estate listing editor turns forever whenever the agent reaches a file change that needs a broker's sign-off. The front-end developer needs a signal for swapping the spinner for a prompt.

Claude Managed Agents provides one. When a tool under the `always_ask` permission policy is called, the session emits `session.status_idle` with `stop_reason.type: requires_action`. It remains paused until the client sends a `user.tool_confirmation` event:

```json
{ "type": "user.tool_confirmation", "tool_use_id": "sevt_abc123", "result": "allow" }
```

Here `tool_use_id` is the event ID of the tool-use event that triggered the pause. One handler covers the `auto` policy too: when the server's evaluation of a call ends in a pause, the client answers with the same event. An exception applies to async tools, where only the call asking for confirmation waits and `session.status_idle` might not come.